**The Advantage Solutions event manager compliance tool**

Advantage Solutions was building a compliance tool, in part with Claude Code, for event managers, who oversee in-store product demos. With it, a manager photographs the cart setup and gets a verified compliance check in minutes. The tool replaces a 20-to-30-minute task each shift in which supply availability and compliance items are checked off with highlighters and paper. Advantage projected, in Anthropic's case study, that the automation would redirect over 70,000 labor hours a year to teammate training and floor presence.